**How the code knows whether Claude wants a tool or has answered**

After each Claude API call, a tool-using chatbot must decide between running a tool and showing the reply. The Claude Cookbook's Python customer service agent (published April 3, 2024, configured for `claude-opus-5-5`) runs a tool and calls the API again as long as this condition holds:

```python
while response.stop_reason == "tool_use":
```

In the sample run asking for customer C1's email address, the first response requested a tool and was marked `"tool_use"`, and the second gave the answer and was marked `"end_turn"`. The field that carries these values is `stop_reason`.